`notifications/cancelled`, under the Model Context Protocol (MCP) proposal SEP-1686 (created 2025-10-20), targets the ID of the original request. When that request has an associated task, meaning a unit of work whose state and result can be queried by task ID, the notification causes the task to move to `cancelled` status. The proposal notes that this maintains a clean separation between request cancellation and task lifecycle management. SEP-1686 is preserved as a historical record of the experimental tasks feature in the `2025-11-25` specification and does not reflect changes made after finalization.